`POST /v1/organizations/users/{user_id}` changes a member's role in a Claude Enterprise (claude.ai) organization and needs an Enterprise Admin API key with `write:members`. It can assign only `user` or `managed`, and assigning `managed` also requires `write:rbac_groups`. The Admin API's two member reads need just `read:members`: `GET /v1/organizations/users` lists members or looks one up by email address, and `GET /v1/organizations/users/{user_id}` reads one member by ID.